A marketing designer wants the decks that Claude produces to carry her company's logo, slide template and typeface. These are files to be used in the result, not text for Claude to study, and she asks where they belong in a Claude Code plugin's skill.

The skill-development skill in Anthropic's plugin-dev toolkit assigns them to the `assets/` directory. It holds files that are not meant to be loaded into context but are used within the output Claude produces: templates, images, icons, boilerplate code, fonts and sample documents that get copied or modified. Its examples fit her case: `assets/logo.png` for brand assets, `assets/slides.pptx` for PowerPoint templates and `assets/font.ttf` for typography.

Two benefits are given. The directory separates output resources from documentation, and it lets Claude use files without loading them into context.